Consider a pipeline that sends quick classification work to Claude Haiku 4.5 as `claude-haiku-4-5-20251001` and longer drafting to Claude Sonnet 4.6 as `claude-sonnet-4-6`. Its maintainers have two timelines to track, one for each string. One ID carries a snapshot date and the other is dateless, yet both kinds are handled alike: Anthropic gives every individual model ID its own distinct deprecation and retirement schedule.